The header `anthropic-workspace-id` carries the `wrkspc_`-prefixed ID of the workspace that a Claude API request's API key or access token resolved to. It is included when that workspace is the organization's default workspace too. A successful response sends it alongside `request-id` and `anthropic-organization-id`:

```http
HTTP/1.1 200 OK
request-id: req_018EeWyXxfu5pfWkrYcMdjWG
anthropic-organization-id: 0d0e7a3b-52f1-4c7e-9a51-3f6f2f7c1b9e
anthropic-workspace-id: wrkspc_01JwQvzr7rXLA5AGx3HKfFUJ
```

The last line identifies the workspace behind the response.